Three requests sit in the backlog of an event-planning tool built on self-hosted Claude Managed Agents. Planners want the agent to read venue floor plans and caterer menus. They want to hand over a guest list and get a seating chart back as a file. And they are tired of sending the same venue brochure for each new wedding.

All three match what the Files API is for:

- **Reading:** you have images or documents that an agent should read, such as the floor plans and menus.
- **Working on files:** the agent processes files in its sandbox and returns results, such as the seating chart.
- **Reuse:** one file serves many messages or sessions without another upload, such as the brochure.

On a self-hosted server the Files API is in preview, and none of this works until the operator provides a file store (a bucket, or a directory for servers on one host).